**What's the right configuration if we want our Claude artifacts to stay internal? Is turning off External sharing enough?**

It isn't enough by itself. On Claude Team and Enterprise plans, two separate settings in Organization settings > Artifacts let artifacts go outside: External sharing, for anyone with the link, and Email invitations outside your organization, for specific invited people. Leave both off to keep artifacts inside your organization. On Team plans the email setting is on by default, so check it.

One exception remains even then. Any artifact an Owner allowed individually with "Allow external sharing" can still be shared by link.